**Problem set: thinking and retries of refused Claude requests**

In these problems, a fallback model answers a request that another Claude model declined, and a credit token is what your own retry sends to redeem fallback credit.

*Problem 1.* Claude Opus 5 thinks and then declines, and server-side fallback passes the request to Claude Opus 4.8. Does the second model use the first model's reasoning, and who cleans up the blocks?

*Solution.* It answers without that reasoning, because no permitted fallback model can read the thinking of the model that declined. The API drops unreadable blocks, raises no error and doesn't bill them. Server-side and client-side fallback both handle the blocks for you.

*Problem 2.* A request had no `thinking` field. Its retry on Claude Opus 4.8 adds `thinking: {"type": "adaptive"}` and a credit token. What happens?

*Solution.* The token's match fails, since the field appears only on the retry. Leaving it off makes Claude Opus 4.8 run without thinking. Sending `{"type": "adaptive"}` on both requests avoids both results.

*Problem 3.* Claude Sonnet 5.5 refused a request with `thinking: {"type": "between_tools"}`. Can a retry on Claude Sonnet 5 change the type and keep the token?

*Solution.* No. Only Claude Sonnet 5.5 accepts `between_tools`, so something must change, but the token survives only when `thinking` is left out, and only if the refused request sent `server-side-fallback-2026-07-01`.

*Problem 4.* You retry with no token. Must the target be a permitted fallback model, and must earlier `thinking` and `redacted_thinking` blocks stay?

*Solution.* Any model will do, and the blocks may stay or go. Keep them when the new model can read them, as some models can with Claude Haiku 5.5's blocks.